**Two client names, two packages**

Dmitri, a test engineer at a game studio, typed a Claude example into a plain text editor and compiled it from the command line. The compiler reported that it could not find one of the client classes, because he had imported both names from the same package.

In the Anthropic SDK for Java, the library for calling the Claude API from Java, these two names live in different packages. The client type, which the variable is declared as, is `com.anthropic.client.AnthropicClient`. The class that creates the client through `fromEnv()` is `com.anthropic.client.okhttp.AnthropicOkHttpClient`, with the extra `okhttp` segment.

```java
import com.anthropic.client.AnthropicClient;
import com.anthropic.client.okhttp.AnthropicOkHttpClient;

AnthropicClient client = AnthropicOkHttpClient.fromEnv();
```

Once both imports are right, Dmitri sets the `ANTHROPIC_API_KEY` environment variable, which `fromEnv()` uses to configure the client.